**Recording Claude Code notifications**

Tracking user notifications, or integrating them with an external logging system, can be done with a Claude Code hook on the Notification event. The hook is of type "command" rather than "prompt", uses the matcher "*", and runs this command so that all notifications are logged for audit or analysis:

```bash
bash ${CLAUDE_PLUGIN_ROOT}/scripts/log-notification.sh
```

The "Common Hook Patterns" reference in the hook-development skill of Anthropic's plugin-dev plugin calls this setup the Notification Logging pattern.